**Questions from an engineer who inherited a Priority Tier contract**

Priority Tier is a legacy Claude API service tier that gives an organization's requests precedence over other traffic. These answers apply to organizations that already hold a commitment, because new ones cannot be purchased.

*Which numbers should I look for in the contract?*
Look for two throughput figures, one for input tokens per minute and one for output tokens per minute. A commitment has two further parts: how long it lasts and which model version it covers. A request is assigned to Priority Tier on the basis of sufficient input and output capacity.

*How long could the previous team have signed for?*
A commitment lasts one month, three months, six months or twelve months. Whichever term applies, Priority Tier remains usable up to the contract end date.

*Our contract says Claude Opus 4.6. Does it cover the whole Opus family?*
No. The commitment is bound to a specific model version. Claude Opus 4.7 and Claude Opus 4.8 support service tiers too, but they are different versions from the one that your contract names. Check this before changing `model` from `claude-opus-4-6` to another ID.

*Can the committed tokens serve Managed Agents workloads?*
They cannot, since service tiers are unavailable in Managed Agents. On the Claude API they work through the Messages API.

*How can I confirm that a request was eligible?*
Send it with `service_tier="auto"` to the model that has the commitment, then look for response headers such as `anthropic-priority-input-tokens-remaining` and `anthropic-priority-output-tokens-remaining`. Their presence shows eligibility, even when the request was over the limit.